**What a Linked billing spend cap counts**

The spend cap in Linked billing, a Claude Platform beta feature, limits what an app can bill a customer's organization each month for Claude API usage. It counts token costs and web search fees at list prices, before any negotiated discount. The customer's bill can therefore differ from the amount the cap has counted. For a customer with a discount, the cap can be reached before the bill gets to the same figure.